A 409 comes back when a service account, a named non-human identity in an Anthropic organization, is given an identifier that another one in the same organization already uses. The identifier has to be unique there and takes the form of a slug: lowercase letters, digits and hyphens, such as `ci-deploy-bot`. In the public beta Anthropic Terraform provider it is the String argument `name`, the single required argument of `anthropic_service_account`.